# Worked Example: Scopes for a Zoom Phone Administration Tool

A developer is building a tool that manages Zoom Phone configuration and pulls reports. The scope list comes from `granular-scopes.md`, the OAuth reference in the Zoom plugin for Claude (anthropics/knowledge-work-plugins), which maps each Zoom API endpoint to a granular scope, meaning an OAuth permission string. Every scope this tool needs is listed only with an `:admin` or `:master` ending, and the developer works with the `:admin` forms.

The tool first adds, updates and removes peering phone numbers through the Provider Exchange endpoints:

```
phone:write:peering_number:admin
phone:update:peering_number:admin
phone:delete:peering_number:admin
```

Next come provision templates, in the order list, get, add, update and delete:

```
phone:read:list_provision_templates:admin
phone:read:provision_template:admin
phone:write:provision_template:admin
phone:update:provision_template:admin
phone:delete:provision_template:admin
```

Directory backup routing rules have the same five operations, shown in the same order:

```
phone:read:list_routing_rules:admin
phone:read:routing_rule:admin
phone:write:routing_rule:admin
phone:update:routing_rule:admin
phone:delete:routing_rule:admin
```

Last, the tool reads the four reports, which are the SMS/MMS charges usage report, the fax charges usage report, the call charges usage report and the operation logs report:

```
phone:read:sms_charges:admin
phone:read:fax_charges:admin
phone:read:call_charges:admin
phone:read:operation_logs:admin
```

That makes 17 scopes. In both the template and routing rule groups, the list endpoint uses a plural resource beginning with `list_`, while get, add, update and delete share a singular resource name and differ only in the action word. Each report has one read scope of its own. Replacing `:admin` with `:master` on any line yields the other form that the file lists, while dropping the suffix yields a string that the file does not list for these endpoints.